**Decision guide: which deadline log-leave sets first**

When an employee starts a leave, the log-leave skill in the employment-legal plugin (part of Anthropic's claude-for-legal repository) creates a leave register entry holding the minimum needed to begin deadline tracking. Its purpose is to let the leave tracker watch the designation, certification and exhaustion clocks from the first day. Which clock produces the first deadline depends on answers collected at intake.

Claude gathers those answers in one prompt instead of asking question by question. Six items describe the leave itself: the employee's name or role (anonymized is acceptable), the state of work, the leave type, the start date, whether the leave is intermittent, and the expected return date if known. The state matters because it determines which rules apply. The last two items drive the deadline: whether the designation notice has been sent and when, and whether medical certification has been requested and when.

| Situation at logging | First upcoming deadline |
|---|---|
| Designation notice not yet sent | 5 business days from the leave start |
| Medical certification requested but not received | 15 days from the request date |
| Both sent and received | At 75% exhaustion |

The first two rows differ in their units and their starting points. The designation deadline counts business days and runs from the day the leave began. The certification deadline is stated simply in days and runs from the day certification was requested, a date that the intake prompt collects. The third row is a share of exhaustion and not a fixed count of days.